Some controls in Security posture results from Claude Platform's Compliance API have nothing to show on one side of the comparison between actual and recommended. An `allowed_invite_domains` entry, for example, can report "example.com" with no recommendation for that organization, which appears as `desired_state` set to `null`. A manual control has no current reading, and neither does a control whose value was not read; both cases appear as `current_value` set to `null`.